Upgrading the tool and upgrading the model are separate jobs for a developer who works with Claude in Amazon Bedrock (`bedrock-mantle`) through Claude Code. Code that targets an older model can be handed over for migration with a prompt such as `/claude-api migrate this project to the latest Claude Opus model`. The tool itself should be the latest version of Claude Code when used with this Bedrock service, and one command upgrades it:

```bash
claude update
```